**Q: I'm curious how the Zoom plugin's virtual camera sample turns a video file into frames, keeps it playing after the end, and stays at a steady speed. What's it doing under the hood?**

It uses OpenCV. The Windows Meeting SDK example in the Zoom plugin of anthropics/knowledge-work-plugins opens the file with `cv::VideoCapture`. When a read fails, it resets `cv::CAP_PROP_POS_FRAMES` to 0 so that the video loops. Each frame is converted from BGR to YUV420 (I420), the format the virtual camera sends:

```cpp
cv::Mat frame;
if (!cap.read(frame)) {
    cap.set(cv::CAP_PROP_POS_FRAMES, 0);  // Loop video
    continue;
}

// Convert BGR to YUV420 (I420)
cv::Mat yuv;
cv::cvtColor(frame, yuv, cv::COLOR_BGR2YUV_I420);
```

Speed is controlled by sleeping 33 ms per frame for 30 fps, with `std::this_thread::sleep_for(std::chrono::milliseconds(33));`.